Any caller can put `Y21lay12YWxpZGF0aW9u` in a request, so seeing it in CloudTrail doesn't establish that an access-denied error came from Anthropic's check on a customer-managed encryption key (CMEK). On Claude Platform and Claude Enterprise, a filter for the expected errors therefore needs `userIdentity.accountId` (`915198916910`) and `resources.ARN` (`arn:aws:kms:<REGION>:<AWS_ACCOUNT_ID>:key/<KEY_ID>`) as well. The field that is insufficient by itself is `requestParameters.encryptionContext.associatedData`.